**Q: New to the Claude Agent SDK. What are my options for changing how Claude behaves? I only know about writing a system prompt.**

Writing your own prompt is one of four methods:

1. **CLAUDE.md**, a per-project file of instructions.
2. **Output styles**, saved as files with user or project scope.
3. **`systemPrompt` with `append`**, which adds your text after the `claude_code` preset, the system prompt that the Claude Code CLI uses.
4. **A custom `systemPrompt`**, a string you write entirely yourself.

Python spells the option `system_prompt`. The four differ in where they live, how they're shared, and what they keep from the preset. The first two are files and the last two live in code. Only the custom string loses the preset's tool guidance and built-in safety unless you supply them.